**`{"type": "auto"}`: run, deny or pause**

`{"type": "auto"}` is the Claude Managed Agents permission policy under which the server evaluates every tool call and settles on exactly one outcome.

| Server's finding | Outcome |
|---|---|
| Safe | The call runs |
| High-risk | The call is denied |
| No determination | The call pauses for `user.tool_confirmation` |

`user.tool_confirmation` is the event a client sends to allow or deny a paused call. The policy is not a human checkpoint, because a call judged safe executes before any person sees it, and its effects may not be reversible.